**Tracing key-driven connector decisions**

Not every call to the beta Connectors API for Claude Enterprise leaves a trail. A read is never logged, and a write with no effect is skipped too. Effective writes on connector requests and blocks do get logged, under the organization of the key that made them. To review these records, query the Activity Feed using a key scoped with either `read:org_audit` or `read:compliance_activities`. The key behind each write appears there as an `api_actor`.